**Routing an Agent SDK application through a gateway**

To send an Agent SDK application's requests through an LLM gateway (a proxy between Claude Code and the model provider), set the gateway address and credential as environment variables. No dedicated gateway parameter exists, because the SDK spawns a Claude Code process and hands it an environment. Set the values in the parent process, or supply them through the `env` option, as in TypeScript:

```ts
const result = query({
  prompt: "...",
  options: {
    env: {
      ...process.env,
      ANTHROPIC_BASE_URL: "https://llm-gateway.example.com",
      ANTHROPIC_AUTH_TOKEN: process.env.GATEWAY_KEY,
    },
  },
})
```

The spread is there because TypeScript's `env` replaces the inherited environment, whereas Python's merges onto it.